# Code review: printing Claude's response in the Deepgram interview notebook

**Under review:** the closing lines of the Claude Cookbook notebook from April 10, 2024 that turns a Deepgram audio transcript into interview questions using the Anthropic Python SDK. Here `client` is an `anthropic.Anthropic` client, `formatted_messages` holds the transcript as a user message, and the system prompt is shortened to `"..."`.

```python
response = client.messages.create(
    model="claude-opus-5-5",
    max_tokens=1000,
    system="...",
    messages=formatted_messages,
)

content = "".join(block.text for block in response.content if block.type == "text")

parts = content.split("\n\n")

for part in parts:
    print(part)
    print("\n")
```

**The request.** Four arguments go to `client.messages.create`: `model` set to `"claude-opus-5-5"`, `max_tokens` set to `1000`, `system` for the instructions and `messages` for the transcript.

**Collecting the text.** The code loops over `response.content` one content block at a time instead of printing it directly. The condition `block.type == "text"` admits only text blocks, so `block.text` is read from those blocks alone. Joining on the empty string `""` concatenates the pieces with nothing inserted between them, and `content` ends up as one string.

**Formatting for the reader.** Calling `content.split("\n\n")` cuts that string wherever two newline characters appear in a row, which is to say at blank lines. The loop prints each resulting part and then calls `print("\n")` to leave extra space after it. This step affects only the layout and does not change the wording of the questions.

**Order of operations.** The join has to come before the split, because `split` works on the single string that the join builds. When the cell succeeds, the output is a list of interview questions based on the original audio file.